**Q: I imported my memories into Claude, and it kept my projects but dropped my hobbies. Is that a bug? Can I add them back?**

That can be expected behavior. Claude's memory is designed to focus on work-related topics, so Claude may not retain imported personal details unrelated to work. Imports are also experimental and don't always succeed. In the new memory experience, you can add specific information yourself: go to Settings > Your Claude, select "Open" next to Claude's memory, and enter it in the "Tell Claude what to change" box. In the older Settings layout, go to Settings > Memory instead. Asking Claude in a chat is another way to add it.